`text_editor_20250728` is the `type` of the Claude API's text editor tool, whose `name` is `str_replace_based_edit_tool`:

```json
{"type": "text_editor_20250728", "name": "str_replace_based_edit_tool"}
```

The declaration accepts an optional `max_characters` field, which caps the output of `view`, the command that returns file contents or a directory listing. The Java SDK offers a typed builder, `ToolTextEditor20250728`, in `com.anthropic.models.messages`. Other statically typed SDKs name their classes by the same pattern.